**Briefing: the AlloyDB plugin in the Claude plugin marketplace**

AlloyDB is a plugin listed in the Claude plugin marketplace on claude.com, at https://claude.com/marketplace/plugins/alloydb. It is for working with an AlloyDB for PostgreSQL database and the data in it. The listing describes the plugin in one sentence: "Create, connect, and interact with an AlloyDB for PostgreSQL database and data."

*Name.* The plugin is listed under the single word AlloyDB. The database product that it works with has the longer name AlloyDB for PostgreSQL.

*Scope.* The description names three actions: create, connect and interact. It also names two objects, the database and the data. The plugin therefore covers setting up an AlloyDB for PostgreSQL database, establishing a connection to one, and working with the database and its contents.

*Status.* The marketplace marks the AlloyDB plugin as "Anthropic verified". The label appears next to the plugin's name and description.

*Installs.* The listing displays an install count, which stood at 903 when the page was recorded. That number is a reading from one moment.